A vineyard's cellar software sends one request about harvest records and wants to react to what the agent does next. The draft Python code posts the request at the top of the file and connects a listener further down.

For a Claude Managed Agents session (beta), reverse that order. Open the event stream first, and send the `user.message` from inside the `with` block:

```python
with client.beta.sessions.events.stream(session_id) as stream:
    client.beta.sessions.events.send(
        session_id,
        events=[
            {
                "type": "user.message",
                "content": [{"type": "text", "text": "Which lots were picked early?"}],
            },
        ],
    )
    for event in stream:
        match event.type:
            case "workflow_run.created":
                print(f"Run started: {event.name}")
            case "session.status_terminated":
                break
```

The `for event in stream` loop reads events, and `match event.type` routes each one. Here `workflow_run.created` announces a workflow run, the execution of a program that the agent wrote to run many agents. A full client adds branches for idles and tool calls.